**Our team has had a CLAUDE.md for Claude Code for a while, and it's mostly generic best practices. What separates a useful one from ours?**

According to Anthropic's CLAUDE.md guide of November 25, 2025, the most effective files solve real problems, and it gives three examples. Such files document the commands you type repeatedly. They capture the architectural context that takes ten minutes to explain. They also establish workflows that prevent rework. On generic content, the guide is direct: this project context file should reflect how your team actually develops software, "not theoretical best practices that sound good but don't match reality."